# Design note: retiring a model for a mixed-platform team in Claude Code

**Goal.** Refuse requested switches to Opus 4.6 on macOS, Linux and Windows with a `PreModelSwitch` hook, which requires Claude Code v2.1.251 or later.

**Coverage.** One event handles `/model <name>`, the `/model` picker, the `Option+P` or `Alt+P` picker and the Model setting in `/config`. It also fires when turning on fast mode changes the session's model, and when an Agent SDK host or Remote Control sends `set_model` or changes the model in `apply_flag_settings`. Automatic fallbacks and resume-time restores are outside its reach.

**Matcher.** Three forms are allowed: an exact name, a `|`-separated list like `claude-opus-4-6|claude-opus-5`, and a regular expression like `.*opus.*`. We chose the exact name `claude-opus-4-6`, since the other two examples also match Opus 5.

**Handlers.** Both versions read `to_model`, the target model ID, and exit 2 with a stderr message if it contains `opus-4-6` or the input is unreadable. On macOS and Linux, the handler is an inline `jq` command:

```json
{
  "type": "command",
  "command": "TO_MODEL=$(jq -er '.to_model // \"\"') || { echo \"Blocked: can't read hook input\" >&2; exit 2; }; case \"$TO_MODEL\" in *opus-4-6*) echo 'Opus 4.6 is retired for this project. Use a newer model.' >&2; exit 2;; esac"
}
```

On Windows, the handler launches a PowerShell script:

```json
{
  "type": "command",
  "command": "powershell.exe",
  "args": ["-NoProfile", "-ExecutionPolicy", "Bypass", "-File", "${CLAUDE_PROJECT_DIR}/.claude/hooks/block-opus-46.ps1"]
}
```

That script parses stdin with `[Console]::In.ReadToEnd() | ConvertFrom-Json -ErrorAction Stop` into `$hookInput`. If parsing fails or `$hookInput.to_model -match 'opus-4-6'` is true, it reports the reason through `[Console]::Error.WriteLine` and runs `exit 2`. Every other target ends in `exit 0`.